One set of rates covers Claude Sonnet 4, Claude Sonnet 4.5 and Claude Sonnet 4.6. In USD per million tokens (MTok), base input is $3, 5-minute cache writes are $3.75, 1-hour cache writes are $6, cache hits and refreshes are $0.30, and output is $15. Availability differs among the three. Claude Sonnet 4 is retired except on Claude Models on Google Cloud (Google managed), and Claude Sonnet 4.5 is retired except on Amazon Bedrock (bedrock-runtime).